**I'm writing error handling for unlinked customers. Which status codes should I catch, and can I keep them running somehow?**

Catch two. After an unlink in Linked billing (Claude Platform OAuth, currently beta), a Claude API request that bills the customer gets `403 user_profile_billing_not_authorized`. If the request was sent with the customer's access token, it can get `401 authentication_error` instead, so a handler that looks only for the 403 will miss some cases.

You can keep serving the customer by setting `bill_to: "self"`. Those requests are at your own cost. Billing the customer becomes possible again only after they approve anew and you exchange the code from that approval.